Changing a decision rule is allowed in a measured latency search, the eval-based comparison of many latency changes to a Claude API workload. The five rules cover the wait and percentile, the quality bar, the cost limit per task, what counts as a difference in seconds, and ties, and they are first written before any comparison. A rule that is altered later carries the reason for the change beside it in the report file.